# Design note: history management for a long research agent

**Context.** The agent is written with the Claude API's Python SDK and uses the tool runner (beta), which executes tool calls and keeps the conversation state. Tasks involve many tool calls and may outgrow the context window.

**Rejected option: rewriting earlier turns.** One proposal trimmed old messages and rewrote the system prompt during the loop. Two constraints argue against it.

- On models with preserved thinking, altering an earlier message, the system prompt, or the tools invalidates every thinking block after the change. The following request can come back with a 400, whether or not we requested thinking.
- The runner defaults to a message thread wherever threads are available, and a thread locks the system prompt, the tools, and the fixed parameters. We could create the runner without a thread to lift that lock, but the preserved thinking constraint is a separate one.

**Decision: compaction at a token threshold.** The API produces a summary when the conversation hits a threshold that we can set. On subsequent requests the runner returns the summary automatically, which lets the task run beyond the context window.

**Configuration.**

1. The runner's `context_management` request parameter gets an `edits` array holding an entry of type `compact_20260112`.
2. Our code supplies the `compact-2026-01-12` beta when it creates the runner, because the runner doesn't add it.

**Consequence.** This runner can't also use compaction on demand through `compact_before_next_turn()`. That helper is unavailable for as long as the `compact_20260112` entry is present, so each runner uses one kind of compaction.